A freelance developer is deciding whether a short conference workshop on hosted agents offered anything past a demo. Her question is what a participant was supposed to have in hand at the end, and whether it pointed toward real deployment.

The session description for "Ship your first Managed Agent," given by Anthropic's Gagan Bhat at Code w/ Claude 2026 San Francisco, promised three outcomes. The first was a running agent, the incident investigator built during the workshop on Anthropic's Managed Agents platform. The second was "the mental model for the server-side loop." The third was a roadmap to production features, with subagents, vaults and memory named as examples. Those production features were offered as a roadmap; the hands-on build covered an Agent, an Environment, a Session, event streaming and custom tools.